A backend developer named Hiro has been handed a scraping project that a colleague generated in Claude Code. Before running it, he wants to know whether he has to track down and add the supporting libraries himself, and which ones the project relies on.

The colleague used the Zyte Web Data plugin, and its marketplace listing says that projects are scaffolded, meaning set up from the start, with all necessary dependencies. It names three of them: `scrapy-poet`, `scrapy-zyte-api` and `web-poet`. The word it uses is "including", so these three are not presented as the complete set. The scaffolding produces a standard Scrapy project that can be run independently, and creating that project is the third of the five stages in the plugin's `/scrape` workflow.